Priya is writing the request checks for her MCP server, and an incoming header reads `=?base64?SGVsbG8=?=` while the JSON body says `"Hello"`. Her first draft compares the two strings directly and refuses the call.

The Model Context Protocol's Streamable HTTP transport mirrors certain body fields into HTTP headers, a design accepted in SEP-2243 (HTTP Header Standardization for Streamable HTTP Transport, created 2026-02-04, now Final). Values can travel inside a wrapper that opens with `=?base64?` and closes with `?=`. The SEP's conformance tests list Priya's exact value as valid Base64: the server decodes it to `"Hello"` and then validates it. Her comparison should therefore run after decoding, at which point header and body agree. Because SEP-2243 is a historical record, she should confirm the rule against the current MCP specification, which is authoritative.